**Briefing for a technical lead: is the feature available to our teams?**

Three product teams want to control the moment at which a long Claude conversation is condensed, for example when a user closes one task and opens another. On-demand compaction fits that need. The application sends a single request with the `compaction` parameter, gets a summary where a reply would normally be, and carries on from that summary. The feature is in beta everywhere it is offered, under `compact-2026-09-04`.

**Team A** calls the Claude API directly with claude-sonnet-4-6. That model qualifies. It is one of four supported 4.x models, along with claude-opus-4-6, claude-opus-4-7 and claude-opus-4-8.

**Team B** works through Amazon Bedrock's `bedrock-runtime`. Its route to the feature is the InvokeModel API, and it must place the beta value in the body of the request.

**Team C** has not picked a cloud. The beta is open on the Claude API, Amazon Bedrock, Claude Platform on AWS, Microsoft Foundry, and Claude Models on Google Cloud, both Anthropic managed and Google managed.

Any team that moves beyond the 4.x generation can choose among these supported models:

| Family | Model IDs |
|---|---|
| Haiku | claude-haiku-5-5 |
| Sonnet | claude-sonnet-5, claude-sonnet-5-5, claude-sonnet-5-6 |
| Opus | claude-opus-5, claude-opus-5-5, claude-opus-5-6 |
| Fable | claude-fable-5, claude-fable-5-1, claude-fable-5-2 |
| Mythos | claude-mythos-5, claude-mythos-5-1, claude-mythos-5-2, claude-mythos-preview |